**Q: How many skills come with Anthropic's Legal Productivity Plugin, and what are they called?**

There are six. The plugin, which lives in the `legal/` folder of the `anthropics/knowledge-work-plugins` repository, lists these skills:

- `contract-review`
- `nda-triage`
- `compliance`
- `canned-responses`
- `legal-risk-assessment`
- `meeting-briefing`

Each has its own `SKILL.md` file in the plugin's `skills/` directory, such as `skills/nda-triage/SKILL.md`. Skills are listed separately from the plugin's five slash commands, and the names differ in places. The skill for contracts is `contract-review` while the command is `/review-contract`, and the skill for non-disclosure agreements is `nda-triage` while the command is `/triage-nda`.